project-artifact, Anthropic's status page plugin, has specific handling for software projects whose workstreams are pull requests (PRs). Its page numbers the PR sequence, which makes the dependency order obvious, and it pulls live PR, CI and review state through the `gh` CLI. The plugin lists `gh` as an optional requirement that applies to PR-driven projects.